**Q: Two leftovers after an interrupt in Claude Managed Agents: one workflow thread wants my approval for a tool, another wants output from my custom tool. I want neither to go ahead. Same cancel for both?**

They need different answers, because they are waiting for different things.

- **The call asking for confirmation:** deny it.
- **The custom tool call that is already allowed:** send a result with `is_error` set to `true`, and put a text in `content` that says why, for example "Cancelled: the user interrupted this task."

Both count as answering the call, and each waiting call from a dynamic workflow run's thread needs an answer. In Managed Agents (beta), a `user.message` returns 400 while the session is `idle` with `requires_action` (with async tools it's usually accepted), so unanswered calls can block your next message to the agent.